**`scripts/`, `references/` and `assets/` in a skill directory**

`scripts/`, `references/` and `assets/` are the three subdirectories that the agent skills open standard suggests for organizing an Agent Skill with supporting files. `scripts/` holds executable code. `references/` holds additional documentation. `assets/` holds images, templates or other data files. The skill's SKILL.md then links to these supporting files and says when Claude should load them.